Server-side compaction addresses the point at which a growing conversation nears the limit of the context window, the text that a Claude model can reference when it responds. Every conversation that keeps growing eventually approaches that limit. On the Claude API, compaction is the main strategy for managing context in two kinds of workload: conversations that run for a long time, and agentic workflows.